**Folder trust prompts in background sessions and demo mode**

Background sessions and demo mode, which `IS_DEMO` controls, started asking whether a folder is trusted on December 9, 2026, with Claude Code 2.1.341. Someone who wants such a session to start without the question can record the answer ahead of time. Open `~/.claude.json` and give `projects["<path>"].hasTrustDialogAccepted` the value `true` for that folder. Windows paths in this entry must use forward slashes (`/`).